**At what point in a bucket outage do we need to involve Anthropic?**

*I'm writing the escalation section of our runbook for Enterprise Frontier Safeguards with a customer-owned Amazon S3 bucket. Is there a threshold, or do we simply fix it quietly ourselves?*

The threshold is about an hour. In EFS, which is in beta, you should restore the bucket as soon as you can in every case. If Anthropic can't write to it for more than about an hour, tell your Anthropic account team at once, and tell them a second time when the bucket works again.

Put both messages in the runbook. Repairing the bucket isn't the last step, because Anthropic then has to run a recovery. That recovery isn't guaranteed to succeed.